**I assumed Claude's memory import would connect to my other AI account and sync things over. What will I actually see when I open it?**

The import works by copy and paste. When you open Claude's memory import flow on the web or Claude Desktop, it displays two things: Anthropic's recommended export prompt and a text box. You copy the prompt into a chat with your previous AI provider, which lists what it has stored about you, and then you paste that output into Claude's text box and click "Add to memory." Because the prompt appears right in the flow, there's no need to save it beforehand. Enterprise organizations on Claude's legacy memory experience can't currently use imports.